**Doesn't deleting a project through the Compliance API take its chats with it? I expected a cascade.**

Not for a classic project, meaning one where `is_coordinated` is `false`. If chats are still attached, the delete returns a 409 saying the project "cannot be deleted as it has chats attached to it." Clear the chats first:

```text
GET /v1/compliance/apps/chats?user_ids[]={user_id}&project_ids[]={project_id}
DELETE /v1/compliance/apps/chats/{claude_chat_id}
DELETE /v1/compliance/apps/projects/{project_id}
```

The first call lists the project's chats. Its `project_ids[]` filter requires at least one `user_ids[]` value, so enumerate user IDs through List organization users beforehand. Run the second call once for each chat returned, then retry the project delete with the third.